# Decision guide: computer use or browser use on Claude Platform

The Claude API offers two Anthropic-provided toolsets for operating a graphical interface. The computer use tool works on a full desktop, and the browser use tool works on webpages. Three questions settle the choice.

**1. Does a narrower tool already cover the job?** If so, use it. Computer use is the most general option and also the slowest one, since Claude typically needs a new screenshot after each batch of actions. It is meant for cases where nothing else fits.

**2. Does the whole task stay inside webpages?** Filling forms, reading page content and working across tabs all point to the browser use tool, which fits such work more closely than computer use does. Your application drives a browser under its own control and sends back screenshots or page state. Besides clicks and typing, Claude can call page-aware member tools (the individual tools inside the toolset), including `read_page`, `find`, `form_input` and `get_page_text`. These let it act on references to page elements in addition to pixel coordinates.

**3. Does the task need arbitrary GUI interaction that specific tools can't reach?** Computer use is then the right choice. Claude receives screenshots of the desktop and issues mouse and keyboard actions, so any application that a human can operate is within reach. This generality is why it subsumes most other tools.

| Task | Better fit |
|---|---|
| Complete a form on a website | Browser use |
| Read content spread over several tabs | Browser use |
| Operate legacy software that has no API | Computer use |
| Perform a visual verification step on the desktop | Computer use |
| Move work across multiple desktop applications | Computer use |